**Is there a way to get Claude to look up real charities instead of just naming ones it remembers?**

Yes, the Benevity connector is built for that. A connector links Claude to an outside service, and this one gives Claude access to Benevity's database of verified nonprofit organizations. With it enabled, you can use Claude to discover charitable organizations that are new to you and to research ones you are already considering. The Benevity connector is available on paid Claude plans (Pro, Max, Ultra, Team, or Enterprise). Its purpose is research, so any donation happens on the nonprofit's own website and not through Claude.